`access_token` and `expires_in` are the response fields that confirm Workload Identity Federation works for a pod using Entra Workload Identity on Azure Kubernetes Service (AKS). Run the test from inside a labeled pod. The pod obtains a Microsoft Entra access token and then exchanges it with the Claude API at `POST /v1/oauth/token`. On success the status is `200`, `access_token` begins with `sk-ant-oat01-`, and `expires_in` is a value in seconds. The pod calls Claude with that short-lived Anthropic token.